Which public companies count as fair peers for the packaging maker that a portfolio manager is studying? His draft list is long and mixed. The valuation reference of the initiating-coverage skill, part of the equity-research plugin in Anthropic's anthropics/financial-services repository, covers peer selection for trading comparables, the method that values a company by how the market values similar ones. Being in the same industry or sector is the primary criterion. The others are a similar business model and revenue streams, comparable size by market cap and revenue, a similar growth profile and margins, and similar end markets and geographies. A typical universe starts with 8-15 companies. He then removes the ones with unique circumstances, which leaves a final set of 5-10 companies.